Getting inventory into Amazon's fulfillment network involves several stages: making an inbound plan, packing, placement, transportation, delivery windows and shipment confirmation. A seller using Claude can be guided through these stages from start to finish by a skill in the Amazon Selling Partner plugin, which is currently in beta on the Claude marketplace. The plugin's page names that skill `fba-inbound-management`.